Priya leads a five-person mobile team. Over a month she tuned Claude Code on her laptop until it suited their repository, and now every new hire asks her to paste her setup into chat. The pasted copies drift apart, and nobody is sure whose is current.

The Claude Code team at Anthropic recommends a simpler route: once you customize Claude Code, check `settings.json` into git. That file holds Claude Code's configuration, so committing it lets everyone on the team benefit from the same setup. Priya can put shared items there, such as a reference to an internal plugin marketplace, which is then added automatically for every developer, or the team's custom spinner verbs. Claude Code is built to work well out of the box, so this step matters only when there are customizations to share.